Working with an eDiscovery platform from inside Claude is the purpose of one Claude marketplace listing, whose description reads "Tools for the Epiq Discover eDiscovery platform." A user adds these tools through the page's "Add to Claude" link. That listing is named Epiq Discover, and its address is claude.com/marketplace/plugins/epiq-discover.